A ski resort's guest-concierge agent runs on servers the resort operates. After moving it to a Claude model released later than the server software, the developer learns that system messages are switched off for that model, and he wonders whether changing clouds would bring them back.

It wouldn't. On a self-hosted Claude Managed Agents server, `system.message` events are off by default for any model newer than the server's release. The default is identical for all five `inference.provider` values, the setting that decides where model calls go: `anthropic`, `bedrock`, `vertex`, `foundry` and `gateway`.

The setting to look at is `system_message_supported`, which belongs to model entries, the server's per-model settings. He should review it before he turns the events on. If he then changes a setting, he restarts the servers so that the change applies.